**`MCP_STORAGE_DIR` and `MCP_INSPECTOR_OAUTH_STATE_PATH` (MCP Inspector)**

`MCP_STORAGE_DIR` sets the MCP Inspector's storage directory, which moves the OAuth state file to `<dir>/oauth.json` and the secrets file to `<dir>/secrets.json`. The web, CLI and TUI clients read it, along with `mcpdo`, the experimental connection client. `MCP_INSPECTOR_OAUTH_STATE_PATH` is narrower: it overrides only the OAuth state file's path, takes precedence over `MCP_STORAGE_DIR`, and is read by the CLI, TUI and `mcpdo` but not by the web client.